**What did Claude Managed Agents add for monitoring in early May 2026? I care about getting notified and about querying less data.**

The May 6, 2026 release addressed both. For notifications, Claude Managed Agents gained webhooks, and the webhook event types include session lifecycle events and vault lifecycle events (vaults hold the credentials that agents authenticate with). For queries, the release added filtering and sorting options: sessions could be filtered by status, and events could be filtered by type or by creation time. A monitoring service could then subscribe to session events and, when investigating one session, retrieve only events of a given type or time range.